# Document integrity in the geometry estimate contract

The geometry estimate is a handoff contract in the claude-for-manufacturing plugin (GitHub repository anthropics/claude-plugins-official). It describes a part as the plant would make it. The `rfq-to-quote` skill emits it at the design step, or an estimator types it by hand, and the `quote-build` skill consumes it. When the part is modeled in Fusion, the CAD backend, the contract guards against a known hazard: the Fusion connector can replay an earlier script into every later call until Fusion restarts, which puts geometry nobody asked for into the document.

The safeguard is an inventory. Bodies and sketches are listed before and after every design step, and the outcome travels with the estimate in a required object, `document_integrity`. The contract's worked example shows a clean run:

```yaml
document_integrity:
  result: clean
  bodies_before: []
  bodies_after: ["Bracket_Upper"]
  sketches_before: []
  sketches_after: ["Profile_Top", "Bore_Sketch"]
  checked_at: 2026-10-13T10:44:00-04:00
  detail: null
```

The body lists hold names as Fusion listed them, and `checked_at` is a timestamp with a zone. The four lists and the timestamp are marked "Degrades" and may be null. The `result` field is required and takes one of four values: `clean`, `foreign_geometry`, `not_checked` or `not_applicable`. The last is reserved for cases in which no CAD document was opened, meaning a `hand_entered` estimate or a STEP file read as text. Any result other than `clean` makes `detail` required, and it must say what was found or why the check could not be made.

A result of `foreign_geometry` means that the design step failed. Such an estimate is not emitted as a usable estimate, and it exists only to report the failure.